Two chores keep slowing a small team that builds a booking website: new features ship with thin test coverage, and the lead engineer spends review time pointing out formatting slips in colleagues' code changes. He wants both handled with less manual effort.

Anthropic's Product Design team used Claude Code for both jobs, as reported in the July 24, 2025 article "How Anthropic teams use Claude Code". The article calls writing unit tests and reviewing code "two critical but tedious programming tasks" that agentic coding tools are popular for automating.

First, the team used Claude Code to write comprehensive tests for new features. Second, it automated Pull Request comments through GitHub Actions, the automation service on GitHub. A Pull Request is a proposed code change submitted for review. In that setup, Claude handled formatting issues and test case refactoring automatically.